An SDR manager has just said yes to adding a webinar segment to a dialer list, and he mentions that the same people could also go into the CRM. The contact-actions skill in the Common Room plugin defines what Claude does next.

With approval given, Claude calls `commonroom_enroll_in_sequence` or `commonroom_push_contacts` to start the run. It then reports the `runId`, the identifier used later to look up the run's outcomes, along with any contacts that were rejected up front. The skill forbids chaining a second run without asking, so Claude does not fold the CRM export into the first approval. It asks the manager about that run separately, with its own audience, action, destination and statement of what can't be undone.